`${user_config.*}` references in a Claude plugin's MCP server point to user configuration options, and each surface handles them differently. Claude Code loads the server and prompts you for the values. Cowork never prompts for values, and it ignores the server when a referenced option has no default. Chat on claude.ai, the desktop app, and the mobile apps ignores the server when its URL contains the reference.